**Q: When my main agent hands work to a sub-agent in the Claude Agent SDK, what actually happens between the handoff and the result?**

The handoff is a tool call. In the Claude Agent SDK for Python, the main agent calls the `Task` tool, naming the sub-agent and passing it a prompt:

```python
Task(subagent_type="researcher", prompt="...")
```

The SDK then starts a completely isolated conversation. That conversation uses the system prompt, tool allowlist and model from the sub-agent's `AgentDefinition`, the object you wrote to define it. In the Agent SDK workshop's briefing demo, the researcher's model is `haiku`. The sub-agent runs to completion, making its own tool calls in its own context, and only its final answer comes back to the main agent.